**Q: I assume I can switch the model on a running Managed Agents session mid-conversation. Why does the road trip planner throw away my trip when I pick a new one?**

That assumption doesn't hold. In Claude Managed Agents, the model and the vaults both attach at `sessions.create`, so a different model or a different vault requires a new session. That is why the road trip planner quickstart's picker starts a new trip, passing the override at creation:

```ts
client.beta.sessions.create({
  agent: { type: "agent_with_overrides", id: agentId, model: "claude-opus-5" },
  // ...
});
```

One thing can change in flight: you can update a credential inside a vault that a running session already holds.